# Plan review: three assumptions about centralized management

An IT team drafted a plan for Claude's centralized management, the Enterprise-plan beta in which a parent organization (the company) gets a console at admin.claude.com above its child organizations (each separate Claude organization). The reviewer corrected three lines.

**Draft: "Replace the IDs in `anthropic-allowed-org-ids` with the parent organization ID."**
Change this to "add". That header carries the network's tenant restrictions, its list of allowed organization IDs. Tenant restrictions already apply to the parent console, so the parent ID, found on the console's General page, has to stay on the list. It doesn't cover the child organizations, so their IDs must remain as well.

**Draft: "Set one session duration and one IP allowlist in the parent console."**
Neither setting moves there. Session duration stays with each child organization during the beta, and every child organization keeps its own IP allowlist. The plan should assign this work to child organization admins.

**Draft: "Build a separate copy of the Finance group for each organization and hide it from the others."**
Copies aren't needed. A group is a collection of users who share the same roles, and it lives at the parent, so a single group can be given roles in any child organization. Each child organization's admins assign those roles in their own organization. Hiding isn't possible yet: until group availability (choosing which child organizations can see and use a group) is available, every Enterprise child organization admin can see every group under the parent.